Three designations are named in one Preferred listing on the Service partners page of the Claude marketplace: Anthropic Preferred Services Partner, AWS Premier Tier Services Partner and AWS Managed Services Provider, where AWS is Amazon Web Services. The firm claiming them says it pairs expertise in both Anthropic and AWS with an agentic delivery system and its own proprietary accelerators. That firm is Caylent.